A hydrologist exported his Claude Desktop data to a zip file on Monday, kept chatting on the old computer on Tuesday, and expected those newer messages to show up on the new computer. He also planned to hand in the old machine that afternoon.

Moving data between computers in Claude Desktop (Claude for Government) is a copy and not a sync. The zip file, exported and imported through **Settings > Import & export**, copies your data across, and the two computers aren't kept in step. Your data stays on the old computer.

Keep the old computer until you finish the move. Once the zip file is no longer needed, delete every copy of it, because it is not encrypted.